**Q: Quick check: if a maintainer approves workflows on an outside contributor's fork PR to anthropics/claude-code-action, those runs still don't get secrets, right? And what does `ci.yml` cover?**

Right. The Claude Code Action contributing guide states that GitHub gives these runs a read-only token and no secrets. The statement applies to pull requests from forks whose author does not have write access, after a maintainer has selected **Approve and run** to start the waiting workflows.

As for `ci.yml`, that workflow runs three things: the tests, the type check and the format check. Contributors are asked to run the same three kinds of check before pushing, using `bun test`, `bun run typecheck` and `bun run format:check`.